**Q: Setting up a Claude Code self-hosted runner on Windows. Where does it check out code by default?**

Nowhere: Windows has no default checkout directory. Claude Code 2.1.229 (August 12, 2026) changed self-hosted runner startup on Windows to require an explicit `--base-dir`, so you have to pass that flag with the directory you want when you start the runner.

One more runner change landed in that release. Self-hosted runner sessions gained support for server-supplied Claude Code hooks, matching how managed environments behave.